**Helm install, Claude Enterprise MCP tunnel, just corrected the tunnel ID. Keep the `tunnel-setup` Secret?**

Delete it. The cleanup after correcting a tunnel domain or ID starts with an Owner revoking, under **Setup tokens** on the tunnel's page in claude.ai, each setup token you got for the correct tunnel that isn't already revoked. On Helm, that same step includes removing any `tunnel-setup` Secret from the cluster. This step is always done, whether or not a different tunnel was involved in the mistake.

Check the name before deleting, because the Secret called `mcp-tunnel` has to stay. For a research preview tunnel in claude.ai, these instructions require release 3.0.0 or later.